Curves for interest rates, credit, inflation and foreign exchange forwards are each matched by a tool in a Claude marketplace listing: `interest_rate_curve` for rates, `credit_curve` for credit, `inflation_curve` for inflation and `fx_forward_curve` for FX forwards. Those four make up the full set of curve tools listed for the LSEG Connector, named for London Stock Exchange Group.